**Which token URLs claude.ai accepts for an MCP tunnel**

Suppose an Owner in Claude Enterprise enters an OAuth token URL for an MCP tunnel connector and claude.ai refuses it. The URL is neither under `tunnel.anthropic.com` nor on the origin used by **Authorization endpoint**, and those are the only permitted locations. Choose an address that meets one of the two conditions. The restriction belongs to the **Token endpoint** field of the Tunnel OAuth configuration.